**`policy_advisor.md` in OpenShell 0.1.2**

`/etc/openshell/skills/policy_advisor.md` is the policy advisor guide that NVIDIA OpenShell's supervisor installs. On OpenShell 0.1.2's docker driver it goes into the supervisor's own root filesystem, not the workload's. In the openshell-policy run (anthropics/claude-quickstarts), an agent lacking the guide found `policy.local` but would not guess its API. The reference's sandbox image therefore carries 0.1.2's guide in `sandbox/openshell-skills/`, and that copy has to be updated along with OpenShell.